Trimming, rewording or stripping thinking blocks from recent turns is the wrong move after summarizing the earlier part of a Claude API conversation. The recent turns must go back unaltered. They sit in the middle of the next request, with the summary ahead of them and the user's newest message behind them:

1. The block that the compaction request returned.
2. The kept turns, identical to the stored history, thinking blocks included.
3. The new `user` message.

That ordering defines the continuation step of keep-tail compaction, a beta feature using `compact-2026-09-04`.